Cabinetmakers ask a woodworking app for quick unit conversions and for full cut lists that minimize waste. The developer, using Claude Sonnet 5.5, wants more careful reasoning on cut lists and has been adding "think harder" to prompts.

Effort is the recommended way to control thinking depth wherever adaptive thinking is available. Adaptive thinking, the default on Claude Sonnet 5.5, lets Claude determine when and how much to think. In that mode the level in `output_config.effort` affects both how often thinking happens and how deep it goes. Higher levels make Claude think more readily and for longer. Lower levels let it skip thinking altogether on simpler problems.

Cut-list requests can therefore go out at `high` and conversions at `low`. Thinking counts toward `max_tokens` on Claude Sonnet 5.5 even when its content isn't returned, so leave room for thinking plus the reply.